The citations feature of the Claude API guarantees that each citation holds a valid pointer to the documents you provided. The guarantee follows from how the API handles them: it parses citations into defined response formats and extracts `cited_text`, the field holding the cited passage, directly. This makes the feature more reliable than writing a prompt that asks Claude to cite its sources.